`AnalyticsProjectActivity` is the object in the Claude organization Analytics API that holds per-project activity data for a given day. A companion type names the dimensions by which chat project activity can be grouped:

```
AnalyticsProjectGroupBy = "rbac_group_id" or "user_id"
```

These two values are the only options. Unlike the plugin and skill grouping types in the same API, `AnalyticsProjectGroupBy` has no `"product"` value.